**Can Claude Code run one script when it needs my approval and a different one when it's sitting idle?**

Yes. Claude Code's `Notification` hook matches on notification type, so give each type its own entry under `hooks.Notification`. A matcher is the string that decides which events an entry handles. Here `permission_prompt` covers approval requests and `idle_prompt` covers Claude going quiet after a response:

```json
{
  "hooks": {
    "Notification": [
      {
        "matcher": "permission_prompt",
        "hooks": [
          { "type": "command", "command": "/path/to/permission-alert.sh" }
        ]
      },
      {
        "matcher": "idle_prompt",
        "hooks": [
          { "type": "command", "command": "/path/to/idle-notification.sh" }
        ]
      }
    ]
  }
}
```

Each script runs only for its own type. An entry with no matcher runs for every notification type.